A sports-statistics app calls the Claude API directly. Each season summary pulls match data through many separate tool calls, and the developer wants to know which models could gather and total it in one script.

Programmatic tool calling does this by letting Claude call the app's tools from code in a code execution container. It requires the code execution tool at version `code_execution_20260120` or later. On the Claude API's Messages API, these models support it:

- Claude Fable 5.2, Fable 5.1 and Fable 5
- Claude Mythos 5.2, Mythos 5.1, Mythos 5 and Mythos Preview
- Claude Opus 5.6, Opus 5.5, Opus 5, Opus 4.8, Opus 4.7, Opus 4.6 and Opus 4.5
- Claude Sonnet 5.6, Sonnet 5.5, Sonnet 5 and Sonnet 4.6
- Claude Haiku 5.5

If the app already runs Claude Sonnet 4.6, it can adopt the feature without changing models.